`right_click` is the tool in the Claude Messages API's `computer` toolset that clicks the right mouse button. The click is made at the specified (x, y) pixel coordinate, or at the current cursor position if `coordinate` is omitted. Its input type is `ComputerRightClickInput`, and the tool use block that describes a call to it is `ComputerRightClickToolUseBlock`, with these fields among others:

```
input: ComputerRightClickInput
name: "right_click"
toolset_name: "computer"
```